# Who signs what: the chain of trust from an AKS pod to the Claude API

Workload Identity Federation (WIF) lets a workload trade a signed JSON Web Token for a short-lived Anthropic access token. When a pod on Azure Kubernetes Service (AKS) uses Entra Workload Identity, two signed tokens are involved, and each has its own signer and its own reader.

**Link one: the cluster vouches for the pod.** Kubernetes projects a service account token into the pod at the path stored in `AZURE_FEDERATED_TOKEN_FILE`. The signer is the cluster's OpenID Connect (OIDC) issuer. Microsoft Entra did not issue it.

**Link two: Entra trusts the cluster.** A federated credential on a user-assigned managed identity tells Entra to accept that issuer for one specific service account. `az identity federated-credential create` names the identity in `--identity-name`, the cluster's issuer URL in `--issuer`, the service account in `--subject` (for example `system:serviceaccount:inference:claude-inference`), and `api://AzureADTokenExchange` in `--audience`. That audience is a fixed Entra value for incoming Kubernetes tokens and has no relation to the Claude API audience.

**Link three: Entra vouches for the identity.** The workload redeems the projected token at `https://login.microsoftonline.com/<TENANT_ID>/oauth2/v2.0/token` using a federated `client_credentials` grant. The access token that comes back has, as its `aud`, the client ID of the app registration that represents the Claude API.

**Link four: Anthropic trusts Entra.** The workload gives this Entra token to the Anthropic SDK as the identity token, and Anthropic checks it against the Entra tenant registered as a federation issuer.

A shorter chain also exists. With WIF for Kubernetes, the pod presents the projected token to Anthropic directly and performs no Entra exchange. In that case the issuer registered with Anthropic is the AKS cluster's OIDC issuer, not the Entra tenant.